**`web_search` omits, `web_fetch` returns an error**

`web_search` and `web_fetch` enforce their domain lists differently in Claude Managed Agents (beta header `managed-agents-2026-04-01`). A domain list is the `allowed_domains` or `blocked_domains` setting on the tool's config entry. `web_search` leaves out any result that its list does not allow. `web_fetch`, when called for a URL that its list does not allow, hands the agent an error result. The matching `agent.tool_result` event carries `is_error: true`, and the content of that event names the code `url_not_allowed`.